A knitting app converts written patterns between garment sizes with Claude. The maker wants a simple rule for what to adjust when either the invoice or the error reports climb.

Effort, a setting chosen for each request on the Claude Platform, trades cost for intelligence and can move both ways. The rule has three branches:

- Patterns are correct but cost is too high: try lower effort on the model already in use.
- Stitch counts went wrong after effort was lowered: restore the effort.
- Stitch counts are wrong and effort was never lowered: try the next model tier up, at that model's default effort.

Among the newest models Anthropic measured, the tiers rise from Claude Haiku 5.5 to Claude Sonnet 5.5, Claude Opus 5.5 and Claude Fable 5.2. An app on Claude Sonnet 5.5 would try Claude Opus 5.5 next.